A product manager keeps her notes file open in VS Code all day while asking Claude general questions about the repository. The notes have nothing to do with those questions, so she closes the tab before each message and reopens it afterward.

By default, the Claude Code extension for VS Code tells Claude which file is open by sending its path. She can stop that by turning off the Attach Open File setting, `claudeCode.attachOpenFile`, in VS Code. The tab can then stay open without the file being included.

There is one exception. If her message includes text she selected in that file, the file is no longer kept out. To avoid that, she can click the **X** beside the selected line count in the prompt box to drop the selection before she sends.